# Briefing: NDWA's growth goal and ambitions for Ask Aya

**Subject.** Ask Aya is the AI support tool that the National Domestic Workers Alliance (NDWA) built on Claude for nannies, house cleaners, and home care workers. It is governed by the workers it serves. NDWA leaders set out their plans for it in a Q&A with Anthropic.

**Near-term target.** Alistair Stephenson, NDWA's Chief Strategy and Impact Officer, said the immediate focus was growth toward a specific goal: bringing 10% of the 2.2 million domestic workers in the U.S. into Ask Aya in the next 36 months, as stated at the time of the interview.

**Direction.** Stephenson described a future with two levels. "The future of Ask Aya is both individual and collective: helping one worker in one hard moment, and helping the workforce as a whole build more power," he said.

**Outside interest.** By Stephenson's account, Ask Aya was increasingly being recognized as a pilot for what is possible when AI is built to serve working people. He reported that other industries and workforce communities were already approaching NDWA and asking for help replicating the model for their own workers.

**Underlying purpose.** Anthropic asked Co-founder and President Ai-jen Poo about the bigger goal beyond helping workers negotiate. Her answer placed connection among workers ahead of information alone: "Anybody can get information. It's about what that information leads you to, and what we're trying to lead people to is each other."